**Answering a prompt while a draft is still unsent**

If you have typed a message in Claude Code without sending it, a pending approval request or question holds off until you handle that text. Pressing Ctrl+S stashes the message, and sending or clearing it works as well. After any one of those three steps you can give your answer. This waiting behavior for permission prompts and questions arrived on December 7, 2026, as a change in Claude Code 2.1.339.